Kenji's room-booking MCP server answered every request on his laptop after he switched it to HTTP. He is about to deploy it to a hosting service at `rooms.example.com` and assumes that the same startup line will do.

It needs more, because on a hosting service requests reach the server over the network. With the MCP Python SDK, he also sets `host` and `allowed_hosts`:

```python
from mcp.server.transport_security import TransportSecuritySettings

security = TransportSecuritySettings(
    allowed_hosts=["rooms.example.com", "rooms.example.com:*"],
)

if __name__ == "__main__":
    mcp.run(
        transport="streamable-http",
        host="0.0.0.0",
        transport_security=security,
    )
```

The `host="0.0.0.0"` argument opens the server to requests from the network. The `allowed_hosts` setting lists the server's public hostname, and the SDK refuses requests sent to any other name. Neither setting replaces sign-in, which still decides who can call the tools and which Kenji should add first.